A marketing agency's operations developer is writing a weekly report on Claude Enterprise that puts cost figures next to each member's spending cap. The data comes from two different APIs, so she has planned for two credentials, with code that switches between them depending on the call.

One credential is enough. An Enterprise Admin API key can hold scopes (named permissions) from several APIs at the same time. For this report the key needs two:

* `read:analytics`, which reads engagement, adoption, cost, and usage reports through the Claude Enterprise Analytics API, and token usage and cost reports through the Usage and Cost Analytics API
* `read:spend_limits`, which reads the spend limit that applies to each member through the Spend Limits API

The agency's primary owner, who can select any scope, selects both on a single key, and the switching code can be dropped.